Everything at a subway-map startup runs inside one long-lived service, and its team would rather write Access Transparency log checks as a module there than schedule a separate binary. A developer is comparing libraries for signed, tiled logs.

Anthropic's transparency log (beta) follows the C2SP tlog-tiles format, an open specification that serves a log as signed checkpoints plus tiles of hashes and entries. A team that needs its own implementation in place of the open-source `axt-verify` verifier should pick a tlog-tiles library that supports ECDSA note keys.

The implementation then follows Anthropic's verification checklist in order: fetch the verifier key set and match fingerprints, establish the latest checkpoint, check its origin line, verify its signatures, prove append-only growth, prove each event's inclusion, re-check events seen before, and save the verified checkpoint and event records.